A platform administrator at a publishing group oversees three teams that reach Claude in different ways. All three have asked whether Claude can run their many lookups from a script instead of reading every result, and one team uses Claude Haiku 4.5.

What they want is programmatic tool calling: Claude writes a script that calls the team's tools, the code execution tool runs it in a container, and only the script's printed output reaches Claude.

The administrator checks two things. The first is the platform. Programmatic tool calling runs on the Claude API, on Claude Platform on AWS, and on Microsoft Foundry deployments hosted on Anthropic. For a Foundry team, the hosting condition is part of the check. The second is the model. Claude Haiku 4.5 doesn't support the feature, so that team needs another model for it. A September 2026 Claude Academy demo used Claude Sonnet 5 (`claude-sonnet-5`).